Some people prefer to finish a course straight through, while others want to pause, apply a new idea to their own work and ask questions before continuing. Both approaches suit Claude 101 on Claude Academy, which leaves the speed to the learner. A slower learner can put questions about an idea to Claude, the AI assistant the course teaches, before going to the next part.